Archive Federation Rule is a beta endpoint of the Claude API that archives one workload identity federation rule, which is an authorization rule binding an external OIDC identity to Anthropic. The request is a POST to this path:

```
POST /v1/organizations/federation_rules/{federation_rule_id}/archive
```

Its one path parameter, `federation_rule_id`, is a string holding the ID of the rule to archive. The caller needs an OAuth access token with the `org:admin` scope, because the endpoint does not accept Admin API keys.